The incident.io plugin for Claude includes six skills and one hook. The skills are `architecture`, `architecture-author`, `catalog`, `doctor`, `extensions` and `incidents`. The hook is `SessionStart`, which runs when a session starts. These components appear under "What's included" on the plugin's page in the Claude marketplace on claude.com.